`The block is bound to a different conversation` is a 400 error message that points to an edited history. Between two Claude API requests, the code may have changed a tool definition in `tools`, reworded `system` or modified an old message. Any thinking block positioned after that change no longer matches what came before it. Code that only adds to the conversation avoids the problem. On models with preserved thinking, such as Claude Sonnet 5.6, the test that catches these edits is the prefix check.